Two teammates at a sneaker-resale marketplace each set up a login for the same shipping MCP server without telling the other. One assumes that his secretless kind must outrank hers automatically.

His is a `wag` credential, used for workload authorization grants in Claude Managed Agents (beta, available by request). It lets an agent call the server under its own identity with no token to store. It gets no special treatment when another credential matches the same server, and it follows the same rules as other MCP credentials.

Which rules apply depends on where the two credentials sit. If they are in one vault, the ordinary rules for duplicates when adding a credential apply. If they are in several vaults, the ordinary rules for referencing vaults at session creation apply. A session uses one credential for each server URL, so the pair should settle which vault the session references.